From lowest to highest, one Claude model's zero-shot Global-MMLU results climb from 87.0% in Yoruba to 94.0% in Swahili, 95.4% in Bengali, and 96.6% in Hindi and Arabic. Korean follows at 97.0%, Indonesian at 97.1%, and Japanese and German at 97.4%. Simplified Chinese, French and Italian share 97.7%, while Brazilian Portuguese and Spanish lead at 98.1%. Each number on this multilingual benchmark is relative to the model's English score and offers no cross-model ranking. The column belongs to Claude Haiku 5.5.